**Q: Order of operations: our Claude Enterprise MCP tunnel has a setup token from earlier, but we're supplying certificates ourselves. Revoke before or after?**

Before. This applies to both "Your own CA" and "Your own server certificate". Until a setup token is revoked or expires, its holder can add or revoke a certificate authority (CA) on the tunnel.

For each token:

1. Ask an Owner to revoke it under **Setup tokens** on the tunnel's page.
2. Print the CA fingerprint of each install of the tunnel, including stopped ones.
3. Have the Owner compare those fingerprints with **Certificates** on the tunnel's page, because revoking a token doesn't remove a CA that it added.

Then set up your certificates on Docker Compose, and skip the revocation step when you reach it later.